Hana, a recruiting coordinator, clicks the settings link under one of Claude's Slack replies in #hiring-pipeline. Her browser leaves Slack for claude.ai, and once there she finds she can't change anything. She wonders whether the link is broken.

Both things have an explanation in how Claude Tag, Claude in Slack, is set up. The Configure page, where you tailor Claude's behavior for one channel, lives on claude.ai and not inside Slack. Editing it requires being signed in to your Claude organization, so Hana should first check that she is.

If she is signed in and the page still won't accept changes, an admin may have restricted editing. Admins can do that, and the page then becomes read-only for channel members. In that case Hana can view the page but will need to take her change to an admin.